**`relaunchEnforcementHours`**

`relaunchEnforcementHours` was added for third-party (3P) deployments in Claude Desktop v1.40609.0 (2026-08-27), for served configuration only. When a served configuration change needed a restart, the key set how many hours users could keep running on the previous configuration. It accepted 0 to 336, and leaving it unset meant 1 hour. At the deadline, Claude showed a restart dialog and restarted on its own after 2 minutes of inactivity.